**Is there a field for passing a GitHub token to the marketplace validator? I'm seeing `marketplace_repo_sign_in_required`.**

There isn't. The Claude Enterprise Plugins API reads GitHub anonymously during validation. `validate_repository` does so for the repository itself, and both `validate_repository` and `validate_archive` do so for plugin sources that are on GitHub but outside the repository. A private repository or private plugin source is therefore reported as not found, and the code you saw can also appear.

For a private marketplace repository, upload a `.zip` to `validate_archive`. Private GitHub sources outside it will still be unreadable.

Sources on hosts other than GitHub are not fetched at all. Such a plugin normally gets the warning `marketplace_validate_source_not_checked` and is checked when the marketplace actually synchronizes.